Hana builds an admin screen that shows details about an agent's saved documents: where each one lives, its size, and when it was updated. The screen never displays the text itself, and her code currently downloads the text and throws it away.

On Amazon Bedrock, the Claude API's Retrieve a Memory endpoint lets her skip the text. It accepts an optional query parameter named `view`, of type `BetaManagedAgentsMemoryView`, which decides whether a `memory` or `memory_version` in the response carries its `content`. A memory is a text document in a memory store. With `view=basic`, `content` comes back as `null`, and with `full` the text is included.

```
GET /anthropic/v1/memory_stores/{memory_store_id}/memories/{memory_id}?view=basic
```

Retrieve operations use `full` when `view` is omitted, so Hana has to set `basic` herself. The documented example sends the beta header `anthropic-beta: managed-agents-2026-04-01`.